Server-side queuing in Claude Managed Agents stores user events as they arrive and processes them in order. A chat bridge can therefore pass along each quick follow-up immediately, with no need to hold it until the agent replies. Two states break the pattern: `stop_reason: requires_action`, where a call is waiting on the client, and `budget_reached`, where the session has paused at its budget. Both accept only settle events, the ones that resolve existing work and start nothing new, and a `user.message` returns a 400. With async tools, a session waiting on the client usually accepts the message.